Plan, the first of six lifecycle steps for enterprise Agent Skills, produces a list of candidates for Skills, which are packaged instructions for Claude. It starts by identifying workflows that are repetitive, that are error-prone, or that require specialized knowledge. Those workflows are then mapped to organizational roles, and the organization determines which of them are candidates for a Skill.